**Searching and aggregating Datadog trace spans**

Requests for Datadog APM spans need their `filter`, `sort` and `page` fields nested under `data.attributes`, inside a JSON:API envelope whose `type` is `search_request`. The filter holds `query`, `from` and `to`, and the page holds `limit` and `cursor`. To aggregate rather than list spans, the envelope stays the same while `attributes.compute` and `attributes.group_by` are supplied as in log aggregation. The datadog-api skill in Anthropic's claude-tag-plugins repository names the aggregation and search endpoints respectively:

```
POST /api/v2/spans/analytics/aggregate
POST /api/v2/spans/events/search
```